Every Monday, Tomás, a sales coordinator at a furniture wholesaler, finds himself asking Claude to help with the same chore. After the fourth week he wonders whether the job could simply keep happening without him opening a chat each time.

The Make plugin in the Claude marketplace is aimed at this case. According to its listing, the plugin takes recurring work that a user notices in Claude and turns it into Make automations and AI Agents that keep running in the cloud. The repeated task stops living only in the conversation and becomes something that Make goes on running. Tomás would install the plugin through the "Add to Claude" button on the Make listing and then build the automation or AI Agent for his weekly chore from Claude.